Subtitles for short videos are translated by a desktop tool that calls Claude from C#. Its author wants to see the HTTP headers that come back with each reply. Finding only the parsed message, the author starts sketching a raw HTTP call to replace the SDK.

The Anthropic C# SDK already offers access to the HTTP response. Placing `WithRawResponse` right after the client makes the call return that response, headers included. Awaiting `Deserialize()` on it then yields the usual `Message` object, so the translation code continues unchanged.

```csharp
using var response = await client.WithRawResponse.Messages.Create(new MessageCreateParams
{
    Model = "claude-opus-5-6",
    MaxTokens = 1024,
    Messages = [new UserMessageParam { Content = "Translate to Spanish: See you tomorrow." }],
});

Message message = await response.Deserialize();
Console.WriteLine(message.ID);
```

Individual headers are read from `response` with `TryGetHeaderValues`, and the request id is on `response.RequestID`.